Claude Code and Claude Cowork, in public beta in Claude for Government Desktop as of July 7, 2026, are described by Anthropic as supporting two kinds of public sector work. In Anthropic's words, "a team can modernize the software behind a public service or work directly with files on the desktop."